A developer at an event planning company wants her web page to show how large each Claude-generated schedule is, but her code stops with `'FileMetadata' object has no attribute 'size'`. According to the Skills cookbook's CLAUDE.md in anthropics/claude-cookbooks, the Files API call `client.files.retrieve_metadata(file_id)` returns a `FileMetadata` object whose size field is named `size_bytes`, so reading `size` raises that error.

```python
metadata = client.files.retrieve_metadata(file_id)
print(f"Size: {metadata.size_bytes} bytes")
```

The object's fields are `id`, `filename`, `size_bytes`, `mime_type`, `created_at`, `type`, `downloadable` and `expires_at`. After switching to `size_bytes`, she can use the same object to display `filename` and `created_at` beside the size on her page.